**`client.organization().rbac_groups().members()`**

`client.organization().rbac_groups().members()` manages who belongs to an RBAC (role-based access control) group in the Anthropic Rust SDK. `list(MemberListParams)` calls `GET /v1/organizations/rbac_groups/{rbac_group_id}/members` and returns `Page<RbacGroupMember>`. `add(MemberAddParams)` sends `POST` to the same path and returns `RbacGroupMember`. `remove(MemberRemoveParams)` calls `DELETE /v1/organizations/rbac_groups/{rbac_group_id}/members/{user_id}` and returns `DeletedRbacGroupMember`. It lacks the `retrieve` and `update` methods that `client.organization().workspaces().members()` has.

```rust
// params: MemberAddParams
client.organization().rbac_groups().members().add(params).await;
```